Two developers share an office and one complaint: flipping to a separate terminal window to talk to Claude Code breaks their concentration. Aisha writes TypeScript in VS Code, while Lukas builds a Java backend in IntelliJ.

Each has a Claude Code extension for their editor. Aisha should use the VS Code extension, which is meant for working inside VS Code with no switch to a terminal. It shows inline diffs, has an integrated terminal, and supplies file context. Lukas should use the JetBrains extension, which covers IntelliJ, PyCharm, WebStorm, and other JetBrains IDEs. It gives him a diff viewer, selection sharing, and a terminal session.

Both extensions trade some CLI-only features for visual review and editor integration. If either developer needs scripting or the Agent SDK, those remain in the Claude Code CLI.